# `disableBundledSkills` and `CLAUDE_CODE_DISABLE_BUNDLED_SKILLS`

`disableBundledSkills` is a Claude Code setting that hides three kinds of items from the model: bundled skills, workflows and built-in slash commands. It arrived in version 2.1.169 on June 8, 2026, together with `CLAUDE_CODE_DISABLE_BUNDLED_SKILLS`, an environment variable with the same purpose. Either one could be used to hide those items.